In Anthropic's Small Business plugin, the content-strategy skill has Claude put two questions to the owner before analyzing sales. The first is how to measure "top performers": by total revenue, by profit margin, by sales velocity (how fast items are selling), or by a combination. The second is whether the owner has seasonality patterns in mind. If the owner does, Claude captures them; if not, Claude uses industry benchmarks for the business's category.